Hana maintains an inventory assistant for a warehouse. Besides what staff type, her server sends its own messages to the agent, marked `isSynthetic: true`, when a stock count finishes. She kept a side table guessing which reply belonged to which of those messages. The Claude Agent SDK for TypeScript made that table unnecessary in version 0.3.265, which added `user_message_uuid` and `user_message_uuids` to a synthetic turn's first reply and to its result. The two fields name the message that started the turn. The condition is that the message was sent with both `isSynthetic: true` and a `uuid`. Hana gives every such message its own `uuid` alongside `isSynthetic: true`, then compares that value with `user_message_uuid` or `user_message_uuids` on the first reply or the result.